Before fetching a single conversation, a cruise line's developer had sketched a cursor loop, assuming that claude.ai messages always arrive in pages. For most chats the loop is unnecessary.

The Compliance API's Get chat messages endpoint, for Claude Enterprise organizations, returns the chat's full message set in one response when `limit` is omitted. Paging is an option for very long chats, controlled by `limit`, `after_id` or `before_id`:

```bash
curl --fail-with-body -sS -G \
  "https://api.anthropic.com/v1/compliance/apps/chats/claude_chat_01H5CWunD7RpVJ5bHa8RCkja/messages" \
  -H "x-api-key: $ANTHROPIC_COMPLIANCE_ACCESS_KEY" \
  -H "anthropic-version: 2026-10-21" \
  --data-urlencode "limit=100"
```

The response includes `has_more`, `first_id` and `last_id`. While `has_more` is true, the next request passes `last_id` as `after_id`. Dropping the `limit` line brings back everything at once. The key must be a Compliance Access Key with `read:compliance_user_data`; an Admin API key gets 403 Forbidden.